A parser reading Claude Tag or new projects experience transcripts from the Compliance API (Claude Enterprise only) should not assume that the first `user` message starts with a person's prompt. That message usually opens with a tagged block of session instructions and context, which can even make up the whole message. The block is `<session-context nonce="...">`, and its closing tag carries the `nonce` attribute as well.